**Q: CLI sign-in, federation, App Attest: these look unrelated. Why do they get grouped together when people talk about Claude auth?**

They run in different places but produce the same kind of credential. CLI sign-in is for your own computer, Workload Identity Federation is for CI, servers, and clusters that have an identity provider, and App Attest is for iOS and macOS apps. In all three cases your code ends up with a short-lived access token for one workspace in your organization.

The practical gain is that no key exists for you to create, copy, or rotate. The fourth method for calling the Claude API, the Developer API key, differs here: it's a secret that you create and send with each request.